**Total beginner here! I exchanged the code and got JSON with a `Bearer` token in it. Is that the thing that tells me who just logged in with Claude?**

It isn't. The `access_token`, which comes with `token_type` set to `Bearer` and `expires_in` set to `3600`, expires after 1 hour, and sign-in makes no use of it. In signing in with Claude (currently a Beta Service), the person's details travel in the ID token, found in the response's `id_token` field. No other field identifies the person. You receive `id_token` only when `scope` includes `openid`, so if your JSON lacks it, add `openid` to the authorization request, for example `openid email`. Validate the ID token before relying on its claims.